Nobody on the staffing plan for a chemistry-homework helper is responsible for flagged conversations. The product owner left that row empty, reasoning that Anthropic's reviewers would handle anything the safety checks caught, even though the helper's workspace writes its safety records to the company's own bucket with zero retention.

The workspace is on Enterprise Frontier Safeguards (EFS), a beta Claude Platform offering for eligible organizations, and under EFS the row needs a name. Anthropic Human Review is always off with EFS. Anthropic still runs automated safety monitoring, and the flagged cases it finds are called Safety Cases. People at the customer's organization review those cases, and reviewers at Anthropic do not.

The work divides cleanly: detection is automated and operated by Anthropic, while the human review falls to the company that builds the helper. The product owner should assign colleagues to review Safety Cases.